**Q: Reading through the Claude Cookbook demo on warming the cache, I noticed the prompt starts with the current time. Does Claude need to know the time to analyze SQLite code?**

The timestamp has nothing to do with the analysis. The speculative prompt caching example (May 15, 2025) includes it to prevent cache sharing across different runs. It sits at the start of the text block marked with `"cache_control": {"type": "ephemeral"}`, ahead of `btree.h` and `btree.c`, as a line inside a Python f-string:

```python
f"""
Current time: {datetime.datetime.now().strftime("%Y-%m-%d %H:%M:%S")}
"""
```

The time is captured when the initial message is built. Within one run, the same initial message is reused, so the warming request and the later question carry an identical timestamp.